The day after its organization was granted access to Anthropic's safeguards program, a shipping broker's developer sees nothing different about the workspace behind a quote-drafting tool on Claude Platform on AWS. She wonders whether the grant failed, and whether she could undo it and start again.

The grant worked as designed. Getting access to Enterprise Frontier Safeguards (EFS, in beta) doesn't turn EFS on for any workspace. An Organization Admin does that separately in the Claude Console, one workspace at a time. Access did change something at the organization level, though: it turned on the Compliance API for her organization.

Undoing the grant isn't in her hands either. An organization can't remove its own EFS access. If the broker wants it removed, the route is to contact its Anthropic account team.